`sources.enabled.slack_workspace` is the workspace settings level for the `enabled` setting in the Anthropic Terraform provider's `anthropic_beta_claude_tag_slack_workspace` data source. Its single attribute, `slack_workspace_id`, is a read-only String holding the workspace's identifier, which starts with `slws_`. This differs from Slack's own identifier for the workspace, which starts with `T` and is found in `slack.workspace_id`.

```text
sources.enabled.slack_workspace.slack_workspace_id    (starts with slws_)
slack.workspace_id                                    (starts with T)
```